"Everything is already filled in, so why can't we reach anything?" Dana, an Owner, is looking at the settings for her QA team's common Claude Code setup. **Network access** reads **Limited**, **Allow package managers** is checked, and the hosts are listed under **Allowed domains**. Still, since the organization had the unified HIPAA configuration applied, the team's cloud sessions reach none of those hosts.

The missing step is saving. Sessions in a shared cloud environment, the configuration that Claude Code cloud sessions run in, get none of its domains until an Owner saves it with the unified HIPAA configuration applied. Dana opens the environment for editing on the **Cloud environments** page in admin settings and saves it even though nothing needs changing, accepting the notice if one appears. After she saves, each developer starts a new session in the shared environment.